**Q: Someone rolled our scan project's threat model back to an older draft in Claude Security. What does a rollback look like in the activity log?**

It has its own type in the Claude Compliance API feed at `GET /v1/compliance/activities`: `claude_security_knowledge_document_version_restored`, object `ClaudeSecurityKnowledgeDocumentVersionRestored`. The event means that an earlier version of a Claude Security scan project's knowledge document, such as its threat model, was written back as the document's newest version.

```
GET /v1/compliance/activities?activity_types[]=claude_security_knowledge_document_version_restored
```

It carries `actor` (who restored it), `memory_id` (the restored document's memory ID, such as "mem_..."), `restored_from_memory_version_id` (the earlier version whose text was written back, such as "memver_..."), `scan_project_id` and `workspace_id`.